**Unsharing a former colleague's Claude artifact as an Owner**

When an artifact is still shared after its creator has left a Team or Enterprise organization, an Owner or Primary Owner can end the sharing. The artifact's menu offers two choices, "Stop sharing with [organization name]" and "Delete." To reach that menu, go to Organization settings > Artifacts and look up the artifact's name under Published artifacts. This route doesn't cover legacy artifacts, since the list leaves them out.